The maker of a recipe-planning app has two login ideas. Her backend would call Claude with an OAuth token, and her users would sign in with their Claude accounts. Her company buys Claude through its AWS account.

That arrangement is Claude Platform on AWS, which Anthropic operates while AWS supplies authentication and billing. OAuth authentication isn't supported on it. The backend has to use either SigV4, the AWS request-signing method whose service name here is `aws-external-anthropic`, or API key authentication.

For the user-facing half, the relevant feature is signing in with Claude, which is in beta. It isn't currently available on Claude Platform on AWS. To offer it, she needs to create the app in an organization on the first-party Claude API.